**Finding the active model from a Claude Code startup hook**

A `SessionStart` hook in Claude Code that wants to know which model is active will not always be told. After `/clear`, or when a session comes back through conversation recovery, among other cases, the identifier can be absent from the hook's input. When present, it appears in the `model` field, with a value such as `"claude-opus-5"`. Check for that key first rather than assuming it is there.